**Tying a runner back to a build number**

Hana runs release automation. Her pipeline launches Claude Code cloud sessions on a self-hosted environment, and she has been matching runners to builds by comparing timestamps. She would prefer to hand the build number straight to the code that spawns the runner.

Claude Code's `--correlation-id <id>` flag carries such a value. It works together with `--environment`, the flag that creates a new cloud session on a self-hosted environment whose ID starts with `ccpool_`. The ID she supplies is passed to the `spawn-runner` hook as `CLAUDE_RUNNER_CORRELATION_ID`:

```bash
claude -p "Run the build" --environment ccpool_abc123 --correlation-id build-4821
```

Here the hook receives `build-4821` under that name. The flag requires Claude Code v2.1.328 or later, so Hana checks the version installed on her pipeline machines before adding it.